What does each call send, and is it cached? How many calls make up a task, and what runs in the gaps? What is the model writing, thinking included? What does the user see in the meantime? These questions about a slow Claude API application concern its structure, and structural facts that no log shows can be learned in only one place. Answering them costs nothing in API charges, since it means reading the request-building code and the agent loop.